**Q: Claude Code says it couldn't read the stored credentials for my MCP server. Are my sign-ins gone? Should I log in to the server again now?**

Your stored sign-ins are unchanged, so hold off. Claude Code keeps sign-ins for OAuth MCP servers in a credential store, and this error means it couldn't read that store, so the request to the server didn't run. It comes in two forms:

```text
Couldn't read the stored credentials for MCP server "<name>", so the request didn't run. If your Mac's keychain is locked, unlock it, then try again.
Couldn't read the stored credentials for MCP server "<name>", so the request didn't run. Try again.
```

Try again once the store can be read. Sign in again only if the server then asks you to.